**Q: My understanding is that a restraint-of-trade claim under Sherman Act § 1 needs at least two independent parties acting together. Is that how Anthropic's claim-chart skill frames it?**

Yes. In the element templates for the claim-chart skill in Anthropic's claude-for-legal repository, the first element of Sherman Act § 1 (agreement in restraint of trade) is a contract, combination or conspiracy, which the template explains as concerted action between two or more independent economic actors. Four more baseline elements follow. The restraint of trade must be unreasonable, whether it falls in a per se illegal category or is assessed under rule-of-reason analysis. There must also be an effect on interstate commerce, antitrust injury and damages. That makes five in total, offered as a baseline to be confirmed against the controlling statute or pattern jury instruction.